A single, simpler Claude experience across web, desktop, and mobile is what Anthropic says will result from bringing Chat and Cowork together. Anthropic presents this change in an on-demand webinar aimed at admins and security teams, titled "Unified Claude: What it means for admins," and the webinar refers to the combined experience as "unified Claude."